**In Claude for Legal, where do Definely, iManage, TopCounsel and Solve Intelligence show up by default?**

All four ship with the corporate-legal plugin, and each also appears elsewhere. According to CONNECTORS.md in Anthropic's anthropics/claude-for-legal repository, Definely and iManage are default connectors for commercial-legal and corporate-legal. TopCounsel covers three plugins: commercial-legal, corporate-legal and litigation-legal. Solve Intelligence ships with corporate-legal and ip-legal. "Default" here means the connector is listed in the plugin's `.mcp.json` as shipped, and that file in each plugin directory is the authoritative record of what a Claude for Legal plugin includes.